**We're already on Scale, and our Claude API workload is outgrowing it. Is that the ceiling?**

Scale isn't the top. Limits beyond it belong to the Custom tier, and you get there by contacting sales through the Rate limits page in the Claude Console, at `platform.claude.com/spending/rate-limits`.

The route differs on two platforms. If you use Claude Models on Google Cloud (Anthropic managed) or Claude Platform on AWS, go to the same page and use **Request higher limits** if you see that option. On those two platforms the page shows **Custom tier** for every organization, so the label there doesn't tell you your real usage tier.